**Quick curl for pulling a member's record from our Claude API organization?**

*I just want to test from a terminal. Where does the key go?*

Call the Get User endpoint, `GET /v1/organizations/users/{user_id}`, and send the API key as a Bearer token in the `Authorization` header:

```bash
curl https://api.anthropic.com/v1/organizations/users/$USER_ID \
    -H 'anthropic-version: 2026-10-21' \
    -H "Authorization: Bearer $ANTHROPIC_API_KEY"
```

Set two shell variables first: `USER_ID` to the ID of the organization member you want, and `ANTHROPIC_API_KEY` to your key. Keep the double quotes around the `Authorization` header so the shell expands the variable. The `anthropic-version` header is optional on this endpoint. A 200 response contains an `OrganizationUser` object for that member.